Staff who have never managed volunteers can put Claude's volunteer management documents into practice, because the materials carry enough detail to follow. What those staff may still need is a quick pointer to the right document for each situation. Claude Academy's use case "Create a volunteer management system" suggests meeting that need with a simple orientation document titled "How to Use This System", which says which materials apply when.